A recruiting startup has an agent that opens candidates' portfolio pages on a desktop. Its developer also wrote a helper that takes the active window's title and whatever was last copied, and forwards both to other internal code without looking at them.

That helper is a risk under the computer toolset, in beta in the Claude Python and TypeScript SDKs. What is on the screen steers Claude's next action. A page or a notification can attempt to make Claude type into the wrong window, or trigger an action with real effects.

The developer should treat everything on the screen as untrusted, and that includes window titles and clipboard text. Neither should be run or passed on unchecked. The SDK does not apply this precaution. It is up to the driver, which is the developer's class that operates the desktop, and to the deployment around it.